# One condition block, three versions

The key policy for a customer-managed encryption key (CMEK) on Claude Platform on AWS decides which workspaces can use your AWS KMS key. In Anthropic's sample policy, the statement `AllowClaudePlatformOnAWSCrypto` allows `kms:Encrypt`, `kms:Decrypt` and `kms:GenerateDataKey` to a service principal, and a second statement allows it `kms:DescribeKey`. Scope changes happen in the conditions.

**Listed workspaces, for encryption and decryption.** The sample's crypto statement uses this shape. Each array item is a workspace's compartment ID.

```json
"Condition": {
  "StringEquals": {
    "kms:EncryptionContext:anthropic:compartment_uuid": ["<COMPARTMENT_UUID>"]
  },
  "ArnLike": {
    "aws:SourceArn": "arn:aws:aws-external-anthropic:*:<AWS_ACCOUNT_ID>:workspace/*"
  }
}
```

**All workspaces in the account.** Drop `StringEquals` and leave the rest.

```json
"Condition": {
  "ArnLike": {
    "aws:SourceArn": "arn:aws:aws-external-anthropic:*:<AWS_ACCOUNT_ID>:workspace/*"
  }
}
```

**Listed workspaces, for every call.** Swap the `aws:SourceArn` value for an array of full workspace ARNs, and do so in both statements, so that `kms:DescribeKey` is restricted as well. `StringEquals` may stay or go.

```json
"Condition": {
  "ArnLike": {
    "aws:SourceArn": [
      "arn:aws:aws-external-anthropic:<REGION>:<AWS_ACCOUNT_ID>:workspace/<WORKSPACE_ID>"
    ]
  }
}
```

Here `<WORKSPACE_ID>` is the workspace ID that starts with `wrkspc_`, not the compartment ID.

All three versions retain `aws:SourceArn`, and it belongs on both service principal statements. The principal is common to every organization on Claude Platform on AWS, and this condition restricts it to workspaces in the AWS account of your organization. None of the versions uses `aws:SourceAccount`: Anthropic's calls to your key send only the source ARN, so that condition must be left out.